# Worked example: a throwaway worker for self-hosted Claude Managed Agents

A developer wants to watch an agent's tool calls run on a worker of her own, the process that executes tools such as `bash` for a self-hosted Claude Managed Agents server. She has already run `cma-server-admin bootstrap`, which printed three `export` lines for `ANTHROPIC_BASE_URL`, `ANTHROPIC_ENVIRONMENT_ID`, and `ANTHROPIC_ENVIRONMENT_KEY`.

She picks a disposable machine. The agent gets an unrestricted shell that can read everything she can, and on the machine running the quickstart stack that includes the keys in `.env`. The server API key belongs off worker machines, and workers belong in a container or VM with nothing to protect.

In a new shell where `ANTHROPIC_API_KEY` isn't set, she runs the three `export` lines. She then uses these commands in place of the start command that `bootstrap` printed:

```bash
mkdir -p "$HOME/cma-workspace" "$HOME/.config/cma"
cat > "$HOME/.config/cma/worker.inputrc" <<'EOF'
$include /etc/inputrc
set disable-completion on
EOF
histchars= HISTFILE=/dev/null INPUTRC="$HOME/.config/cma/worker.inputrc" \
  ant beta:worker poll --workdir "$HOME/cma-workspace"
```

The `mkdir -p` line is needed because the worker doesn't create its working directory. The three variables make the shell behind the `bash` tool run each command as the agent wrote it. An empty `histchars` stops `!` from acting as a history reference. `HISTFILE=/dev/null` means no history file is read or written. The `INPUTRC` file turns off completion, which would consume every tab character in a command. That file sits outside `cma-workspace`, since the agent's file tools could rewrite it there.

She uses this worker only for the experiment. It holds the environment key and runs all sessions' tools in one process. It also doesn't clone a session's repositories: the session proceeds without them, and her client receives no error.